Once per deploy, or on every turn? The answer tells a developer where a Claude API call should go. `sessions.create()`, `events.stream()` and `events.send()` fire per task or per turn, which places them in application code through an Anthropic SDK. `ant apply`, along with `list`, `retrieve`, `archive` and `--debug`, runs at deploy time or ad hoc, which places it with the Anthropic CLI, `ant`. The deciding property is the cadence of the work.